Animation and pointer input in a Claude Code mod's interface call for a region that a second file, written by the mod's author, is responsible for drawing. The element that provides such a region is `Client`. It differs from `Image`, which draws a PNG or raw pixels, and from `Raster`, which is a grid of colored character cells for things like a heat map or a game board.